**Checking which API features can handle protected health information**

Signing a Business Associate Agreement (BAA) does not by itself allow protected health information (PHI) to go through Anthropic's first-party API. After the Primary Owner signs, the capability still has to be turned on by contacting Anthropic's Sales team or the organization's Anthropic contact. Some API features remain outside the BAA even then. To see which are eligible and which are not, consult the Implementation Guide for Anthropic's HIPAA-ready offering.